One session of a Go-based code-review bot used far more tokens than usual. The developer has the session's running total but wants to find the individual call to the model that was heavy.

In Claude Managed Agents (beta, header `managed-agents-2026-04-01`), two events bracket a model inference call. `span.model_request_start` marks its beginning, and `span.model_request_end` marks its completion. The token counts come with the end event, in `model_usage`. Go and C# expose the field as `ModelUsage`; Java and PHP call it `modelUsage`.

The bot can log `ModelUsage` from every `span.model_request_end` and compare the entries to find the outlier. The running total comes from a different event: `session.usage` is a snapshot of the session's cumulative usage and tracked list cost.